**Q: Newbie here. The Claude Console shows `jti_reused` next to one of my token exchanges. What does it mean?**

It means that you presented a JWT that had already been exchanged. Workload Identity Federation lets a workload trade a signed JWT from its identity provider for a short-lived Claude API access token. When that JWT carries a `jti` claim, Anthropic treats it as single-use by default: every exchange needs a token that hasn't been exchanged before, and a repeat attempt with the same token fails.

The `jti_reused` reason appears on the authentication history page in the Claude Console, at `platform.claude.com/keys/workload-identity?tab=history`. The fix is to supply a new JWT from your identity provider for each exchange.